Where the calls come from decides which tunnel a private Model Context Protocol (MCP) server needs. If employees will reach it from claude.ai, the answer is an MCP tunnel in Claude Enterprise, with the server added as a custom connector. If an application will reach it through the Messages API or Claude Managed Agents, the answer is an MCP tunnel on Claude Platform. A company that wants both kinds of access to one internal server sets up both tunnels.